`created_at[gt]`, `created_at[gte]`, `created_at[lt]` and `created_at[lte]` are optional query parameters of the Claude API's List Plugins endpoint, `GET /v1/organizations/plugins`. Each one takes an RFC 3339 timestamp and sets a bound on when a Plugin was created, and the bounds can be combined in one request.

```
GET /v1/organizations/plugins?created_at[gte]=2026-03-01T00:00:00Z&created_at[lt]=2026-04-01T00:00:00Z
```

The endpoint is available to Claude Enterprise organizations only, and not where HIPAA readiness is enabled or to Claude Platform (Claude Console) organizations.